"It exited cleanly, so the prompt must be in there," reasons a developer at a bike-share operator. He passes `--name` and `--model` as flags to `ant beta:agents create`, the Anthropic CLI command for Managed Agents (beta), and pipes the system prompt in from a templating script.

The clean result proves nothing about the prompt. The `ant` CLI waits at most 10 ms for stdin and skips it if nothing has arrived, which can happen with a running command's output. What follows depends on required fields. When one is missing, `ant` usually fails with a `Required flag` error, and in a piped command that error is the usual sign of a missed body. When none is missing, `ant` sends the request without the body and prints no warning.

Capturing the output first makes the body ready at startup:

```sh
body=$(python3 gen.py) && ant beta:agents create --name "Dock Helper" \
  --model '{id: claude-sonnet-5-6}' <<<"$body"
```